Chat messages that mention a contract, compliance, privacy, an NDA (non-disclosure agreement) or terms count as legal-relevant for the morning summary in Anthropic's legal plugin. Overnight posts in legal team channels, direct messages asking for legal input, and escalations or urgent requests are collected too. This chat scan, which runs only if a chat tool is connected, is part of what the `/brief` skill in anthropics/knowledge-work-plugins asks Claude to do for `/brief daily`.